**`keep_vba=True` and `rich_text=True`**

`keep_vba=True` and `rich_text=True` are two options for openpyxl's `load_workbook` that Anthropic's xlsx skill flags as needed to preserve content. An `.xlsm` file loses its macros unless `keep_vba=True` is passed. Cell text that is only partly bold or italic is flattened unless the file is loaded with `load_workbook(rich_text=True)`. With that second option, the `.value` of such a cell is a `CellRichText` instead of a `str`.